**The sandbox virtual machine's update checks**

The sandbox virtual machine in Claude Desktop on 3P makes update checks of its own, and these follow no proxy. They connect directly, whether or not a proxy is pinned with `egressProxyUrl` or `egressProxyPacUrl` or set in the operating system. The `allowedEgressHosts` key, which lists the hosts that commands in the sandboxed shell may reach, doesn't limit these checks.